Onboarding guides at a hotel group are written in English, while many new housekeeping and kitchen staff read Bengali or Swahili more comfortably. The internal tools developer reaches Claude through Microsoft Foundry and has been pasting the guides into a separate translation step by hand.

Claude can do that job on the platform already in use. On Microsoft Foundry, multilingual support is Available for all Claude models through the Messages API, where it is always on. The Messages API is the only API listed for multilingual support there; Managed Agents is not listed, so the developer builds the tool from Messages API requests.

For translation, the system prompt names both languages: `Translate the user's message from English to Bengali. Respond with only the translation.` A second version names Swahili. Performance varies by language, so both outputs deserve testing before staff receive them.